Campaign-plan, a skill in Anthropic's marketing plugin, organizes its success metrics by campaign type. It covers five types: awareness, lead generation, product launch, retention/engagement, and event/webinar. Each type has its own table naming the metrics and stating what each one measures. The marketing plugin lives in the anthropics/knowledge-work-plugins repository on GitHub.